**As far as I remember, hooks sent on a second initialize are always thrown away. Still true?**

It was true before TypeScript Agent SDK v0.3.238. On those releases, Claude Code ignored `hooks` on every repeated `initialize` request, and the response never carried a `hooks_applied` field that would have told you so.

From v0.3.238 on, the outcome depends on how the repeated request reaches the session. Over the CLI's stdin, the new hooks replace the earlier ones and `hooks_applied` is `true`. A remote session still ignores hooks on a repeated initialize and reports `false`. If you are on a release older than v0.3.238, expect both the old behavior and a missing field.